**Q: `readOnlyHint` or `read_only_hint`? Seeing both in Python Agent SDK code.**

For setting a hint, both work. On the `ToolAnnotations` class in the Claude Agent SDK for Python, which holds behavioral hints for a tool defined with `tool()`, each hint has a camelCase spelling and a snake_case spelling. These two lines are equivalent:

```python
from claude_agent_sdk import ToolAnnotations

ToolAnnotations(readOnlyHint=True)
ToolAnnotations(read_only_hint=True)
```

There is a version condition: the snake_case names require Python Agent SDK 0.2.140 or later.

The free choice applies to setting only. When you read a hint back from the object, the spelling has to match the installed `mcp` package version: `.readOnlyHint` on 1.x and `.read_only_hint` on 2.x.